**Our AWS admin is asking me for the values to put in the trust policy for Claude Tag. Where do I get them, and do I finish the dialog right away?**

On the **Federated agent access** page, go to **Cloud roles** and click **Connect an AWS role**. Find the card titled **Set the role's trust policy to accept these values** and copy its **Issuer**, **Audience** and **Subject prefix** rows. Then click **Cancel**, because you connect the role only after it has been created in AWS.

Two other rows on the card are useful. **Tenant ID for tokens** shows your organization ID. **StringLike sub** shows your Subject prefix with `*` added, which is the value that the trust policy's `StringLike` condition takes.